Students using a chemistry tutoring app ask Claude a question, work on paper for ten or twenty minutes, and then come back. The developer turned on prompt caching in the Claude API for the long tutoring instructions, yet the returning questions keep paying for that prefix again.

The gap between calls is the thing to look at. Where gaps run past five minutes, there are two remedies: the 1-hour TTL (time to live, meaning how long a cache entry lasts) or a keep-alive that holds the cache warm through the pause. Pauses of ten to twenty minutes fall within the reach of the 1-hour TTL.

That setting has a limit. If the app's calls were hours apart, for example one in the morning and the next in the evening, a 1-hour TTL would not reach from one to the other.